While tidying up after a finished pilot, an administrator at a publishing house tries to put the pilot's old workspace on the list of a telemetry destination. The workspace was archived last month and was never listed there. Active workspaces go on without trouble, but this one does not.

The Claude API's Add a Telemetry Destination Workspace endpoint, `POST /v1/organizations/telemetry_destinations/{destination_id}/workspaces/{workspace_id}`, has a restriction that explains it: an archived workspace that isn't on the destination's workspace list yet can't be added. Two conditions combine here, namely that the workspace is archived and that it is absent from the list.

A workspace that is already listed falls under another rule, where the call changes nothing and returns the existing entry. The administrator drops the archived, unlisted workspace from the batch of IDs and continues with the rest.